**Thinking configuration: defaults and limits**

Thinking configuration in the Claude API covers how Claude's thinking, its reasoning before an answer, is set up on supported models such as `claude-opus-5-5`. The configuration has defaults for how thinking is displayed, and certain limits apply to requests that use thinking. Display affects only what is visible. The bill is the same for every `display` value, so hiding the text does not lower it. One limit to plan for is `max_tokens`, a hard cap shared by thinking and text, which cuts off the answer when set too low.